**`/tasks` shows each subagent's model and effort**

`/tasks` and the agent detail dialogs in Claude Code started showing more about subagents in version 2.1.243, released August 25, 2026. For each subagent, they displayed the model it ran on along with its effort level. Both views carried the new information, so it could be read from `/tasks` or from an agent's detail dialog.